The Zoom Server-to-Server OAuth token response, as shown in the example of the Zoom plugin's `build-zoom-rest-api-app` skill, is a JSON object with four fields:

```json
{
  "access_token": "eyJhbGciOiJIUzI1NiJ9...",
  "token_type": "bearer",
  "expires_in": 3600,
  "scope": "meeting:read meeting:write user:read"
}
```

In this example `access_token` holds the token, `token_type` is `bearer`, and `expires_in` is 3600. The `scope` value is a single string in which the scopes are separated by spaces.